**My understanding is that, under Anthropic's clinical-trial-protocol skill, withdrawing consent for future use wipes out both the stored samples and everything learned from them. Correct?**

That is only half right. The skill's Section 10.4 guidance lets a participant withdraw consent for future use at any time, and specimens are destroyed upon request. Data already generated from those specimens, however, may be retained. The same guidance has the protocol specify how long specimens are stored, for example "Specimens stored for up to 15 years" or "indefinitely", and where, either a biorepository or a sponsor facility. Contact information is kept separately from the specimens, and a participant may be re-contacted for additional studies only if they consented to that.